**`run_conversation` (Python, Claude API)**

`run_conversation` is the loop that the Claude Academy course "Building with the Claude API" gives for multi-turn tool use in Python. It calls Claude, records the reply, and stops once Claude no longer asks for a tool. The break check is pseudo code rather than valid Python.

```python
def run_conversation(messages):
    while True:
        response = chat(messages)

        add_assistant_message(messages, response)

        # Pseudo code
        if response isn't asking for a tool:
            break

        tool_result_blocks = run_tools(response)
        add_user_message(messages, tool_result_blocks)

    return messages
```

Here `chat` calls the Claude API, `run_tools` runs the requested tools, and the two `add_` helpers append to the message history.